**The delay between aborting a query and the spawn signal**

A gap of up to about two seconds, or up to seven seconds on Windows, can separate a caller's abort from the firing of `SpawnOptions.signal` in the TypeScript Agent SDK. Before that signal fires, the SDK has closed stdin on the spawned process, which lets the CLI exit cleanly. Code in a custom `spawnClaudeCodeProcess` function that can't wait should therefore watch a different signal. The app's own controller is reachable from the function's enclosing scope, and its signal, `Options.abortController.signal`, fires as soon as the caller aborts.